A database administrator named Tomás runs PostgreSQL on three nodes. He planned to paste all three host names into the connection string for his company's Claude apps gateway, the service that developers sign in to from Claude Code.

The `store.postgres_url` setting takes one host. For several nodes, Tomás should use the address in front of them: a managed service's endpoint, a load balancer, or a virtual IP.

He also needs a readiness grace period longer than a failover takes, because by default `/readyz` reports not-ready as soon as Postgres is unreachable. He sets `store.readiness_grace_seconds`, for example to `300`. The key requires Claude Code v2.1.282 or later on the gateway server, and earlier gateways refuse to start when they find it. With spend limits on and the default fail-open behavior, requests go unmetered until Postgres recovers, so he keeps the value as low as covers the failover.